**Q: Am I right that dates in Salesforce SOQL go without quotes? And is there shorthand for things like "the last 30 days"?**

Yes, literal dates are unquoted. Write a date as `YYYY-MM-DD` and a datetime as `YYYY-MM-DDThh:mm:ssZ`.

The shorthand you want is a relative date literal. The Salesforce API reference in the salesforce plugin of Anthropic's claude-tag-plugins repository lists fixed ones such as `TODAY`, `YESTERDAY`, `THIS_MONTH`, `LAST_QUARTER` and `THIS_FISCAL_YEAR`. Others take a number `n` after a colon, including `LAST_N_DAYS:n`, `NEXT_N_DAYS:n`, `N_DAYS_AGO:n` and `LAST_N_FISCAL_QUARTERS:n`. For your example, substitute 30 for `n` and write `LAST_N_DAYS:30`.